The Migration to AWS plugin on claude.com opens its five-phase workflow for moving from Google Cloud Platform (GCP) to Amazon Web Services with Discover and Clarify. In Discover, the plugin parses Terraform files to build an inventory of GCP resources. In Clarify, it gathers the migration requirements by means of a structured questionnaire. Design, Estimate and Execute follow these two phases.